**Adverse event assessment and follow-up in the clinical-trial-protocol skill**

The clinical-trial-protocol skill in Anthropic's healthcare plugin has adverse events (AEs) assessed at each study visit according to the Schedule of Activities. Events may be elicited by the investigator or volunteered by the participant, and participants are told to report new symptoms immediately between visits. An AE is followed until resolution, stabilization or a determination that it is unlikely to resolve. AEs ongoing at study completion are followed until resolution or for a minimum of 30 days after the last dose. Serious adverse events are followed until resolution or stabilization.